Three data engineers open the same link from Kwame, which names a specific model, yet one of them ends up on her usual model. Kwame suspects a typo, but the link works for the other two.

The Claude mobile app ignores the `model` parameter of a `https://claude.ai/code/new` link, and keeps the person's default model for the Claude Code session, in any of these cases:

- They can't choose the linked model in their model picker.
- Their organization sets the model for them.
- The linked model supports Auto mode, one of the permission modes, and their default model doesn't.

On some Android accounts, the app also ignores any linked model that doesn't support Auto mode. Kwame should check her app version too, since `model` requires iOS version 1.261109 or later or Android version 1.261118 or later.